Late in an afternoon of work on Anthropic's Rust SDK, Darnell hits a warning that he can't clear quickly. Telling the tool to ignore that one line would get his branch passing in seconds.

The `CLAUDE.md` of anthropic-sdk-rust says to silence a checker rarely. Its reasoning is that a suppression, meaning a marker that turns a check off, usually means the code is doing something wrong. The code or its types should be fixed first. A suppression that does stay names its rule and has an obvious reason.

The same file says that type safety comes first. Going around the type system is occasionally necessary, but it is usually a sign that something should be restructured. Darnell therefore reworks the code or its types before anything else, and he keeps a suppression only if he can name the rule and the reason is plain.